**Stream Events on Amazon Bedrock: the URL**

Stream Events is the beta endpoint that delivers the events of a Claude Managed Agents session running on Amazon Bedrock. A client calls it with an HTTP GET request, and the events come back as server-sent events. Two values fill in the address. The AWS region goes into the hostname, between `bedrock.` and `.amazonaws.com`. The session ID goes into the path, after `/anthropic/v1/sessions/`. With both values held in shell variables, the address reads:

```
https://bedrock.$AWS_REGION.amazonaws.com/anthropic/v1/sessions/$SESSION_ID/events/stream
```